Model support for background compaction, the Claude Platform beta that builds a summary while the conversation continues, covers five families:

- Fable: `claude-fable-5-2`, `claude-fable-5-1`, `claude-fable-5`
- Mythos: `claude-mythos-5-2`, `claude-mythos-5-1`, `claude-mythos-5`, `claude-mythos-preview`
- Opus: `claude-opus-5-6`, `claude-opus-5-5`, `claude-opus-5`, `claude-opus-4-8`, `claude-opus-4-7`, `claude-opus-4-6`
- Sonnet: `claude-sonnet-5-6`, `claude-sonnet-5-5`, `claude-sonnet-5`, `claude-sonnet-4-6`
- Haiku: `claude-haiku-5-5`

All 18 are available for the feature on the Claude API. Amazon Bedrock and Amazon Bedrock `bedrock-runtime` each offer it on a smaller set of these models.